**Image rejected: must support amd64/linux**

*Deploying my Claude apps gateway image on Google Cloud fails with `Container manifest type … must support amd64/linux`. I built it on an amd64 machine, so that can't be right, can it?*

It can, because the host architecture is only one of two causes. The error appears when the image was built on a non-amd64 host, and also when buildx emitted an OCI image index. Since your build machine is amd64, the image index is the likely explanation.

The fix is the same in both cases. Rebuild the gateway image with these two flags:

```bash
--platform=linux/amd64 --provenance=false
```

Push the rebuilt image to your Artifact Registry repository and deploy Claude apps gateway again.